**Which parameter controls an agent's web access?**

To decide which websites an agent can search and fetch, a developer working with Claude Managed Agents configures the two web tools, `web_search` and `web_fetch`. Each can carry a domain setting that either permits sites or excludes them. One possible arrangement permits chosen domains for search and excludes chosen domains for fetching, which means putting `allowed_domains` on `web_search` and `blocked_domains` on `web_fetch`. Anthropic introduced these two parameter names, `allowed_domains` and `blocked_domains`, for Managed Agents in the Claude changelog on August 19, 2026.